After bringing a day-long cloud conversation into her terminal, a security engineer named Ingrid scrolls up to find a design discussion from the morning. It isn't there, and she worries that the history was lost.

The likely cause is compaction, which Claude Code performs automatically in a long session by summarizing earlier messages. When a compacted cloud session is teleported, for example with `claude --teleport`, the messages that were summarized aren't copied to the terminal. Claude picks up from the summary instead.

The originals still exist. Ingrid can open the cloud session on claude.ai or in the Claude mobile app and scroll up to read the morning's discussion as it was written, while continuing her work in the teleported terminal session.